A founder of a furniture marketplace needs an agent to sort through a backlog of old supplier catalogs exactly once. He worries that a guided builder will insist on a daily job or rush him through a timed exercise. The launch-your-agent skill for Claude Code, in Anthropic's anthropics/launch-your-agent repository, does neither. Its CLAUDE.md file describes it as "General-purpose, not a workshop", with no clock or "hour" framing and no "recurring task" requirement, so a one-off job on Claude Managed Agents fits. What organizes the work is iteration: scope a first version called v0, launch it and grade it, then layer upgrades on as v1 and v2 through NEXT-DIRECTIONS, the file where planned later versions are written down. His catalog cleanup can be the v0, and larger ideas wait in numbered versions.